**Q: I manage a third-party deployment of Claude Desktop. Some people leave Claude in front on an idle machine, and the downloaded update just waits. Can I cap that?**

Yes, use `autoUpdaterIdleRestartHours`. Claude Desktop v18.57950.1 (2026-12-08) added this key for third-party (3P) deployments. It sets how many hours a Claude window in front can hold back a downloaded update on an idle device. Claude shows a notification one minute before it restarts.

If you leave the key unset, the hold lasts until the update force-installs. Set a number of hours if you want idle devices to restart sooner than that.